**Decision Guide: Scoping a Claude Science Pilot**

Anthropic's Claude Science adoption roadmap gives advice on four choices that a research organization faces when setting up a pilot.

**Which groups should go first?** Identify 2–3 champion groups. Computational biology and bioinformatics are the natural starting point. Look for a motivated lead who is already pushing on AI, and for work that is analysis-heavy and standard-shape.

**What about wet-lab scientists and principal investigators?** Anthropic reports from its own early-access pattern that they follow quickly once they watch a colleague run an analysis they could not have done themselves.

**Which project?** Choose one whose value shows in the first session. The roadmap's examples are a single-cell dataset that would otherwise take three weeks, a CRISPR screen analysis, and a literature synthesis ahead of a program review.

**Who gets access?** On an Enterprise plan, the admin creates or edits a role containing the Claude Science permission, assigns it to the pilot group, then enables the capability. Access is thus limited to the pilot from day one instead of being org-wide. On a Team plan, the admin switches Claude Science on under admin settings → capabilities.

**What if other departments ask to join?** Requests typically arrive during the pilot, and they tend to be for neighboring products. Medical writing and regulatory groups ask for Claude Cowork and the Microsoft 365 add-ins for document work, while scientific computing asks for Claude Code for production pipelines downstream of the analysis. The roadmap advises running those as parallel tracks, without waiting on the Claude Science pilot.